Marta manages the overnight support rotation for a payments team. After a late fix goes out, she often spends the next morning piecing together who asked for it, who worked out the cause and who approved it. Louis Claxton's "The AI-native SDLC playbook" (August 21, 2026) describes a different arrangement using Claude Tag, which was available in Slack at that date and makes Claude a member of incident channels under its own identity. In the playbook's words, "The channel is the audit trail: request, diagnosis, human authorization and fix all stay where the incident was handled." Anyone in the channel can guide the response and test hypotheses. Through MCP, Claude verifies that the metric is back at baseline and confirms it in the thread. Marta would read the channel history to see the whole sequence.